A founder running a small catering business wants his agent to email quotes to clients. He can't connect his mail account today, and he wonders whether to cut emailing from the first version or let the agent act as if messages had gone out.

The launch-your-agent skill, Anthropic's Claude Code skill for building on Claude Managed Agents, rejects both choices. When a connector can't be wired yet, it tells Claude not to drop the capability and not to pretend it exists. The instruction is to "Mock it, visibly." The mock-connectors reference sums up the approach as "design now, wire later."

The reason is continuity. With a visible mock, the first version (v0) already behaves as if the email connector were there. When the caterer later connects his account, the next version is a swap of the mock for the real connector, not a redesign of the agent.